**Resuming a worktree session in the Claude Code VS Code extension**

The Claude Code VS Code extension resumes a worktree session when you reopen its conversation, or when the extension itself reopens it after a window reload. A git worktree is a separate working directory with its own files and branch. The session goes back into that worktree under two conditions: Claude Code created it under `.claude/worktrees/`, and it still exists. The chat panel has a worktree banner, and clicking its **Open** or **Open worktree** button opens the worktree in a new VS Code window.